Agent SDK Dev, a Claude marketplace plugin for developing Claude Agent SDK applications, has verification agents that check an application and summarize the outcome as an overall status. The status takes one of three values: PASS, PASS WITH WARNINGS or FAIL. Alongside it, the agents supply specific recommendations, and those recommendations reference the official SDK documentation.